**Conflicting values in KoalaFix: does the last write win?**

No. In KoalaFix, the shared memory connector for software teams using several AI tools, the deciding factor is standing, not the order of saving. When two people save different values, the one with more standing wins. If their standing is equal, the tie opens a dispute, and a person has to settle it. The listing puts the rule this way: "When two people save different values, more standing wins; a tie opens a dispute for a person to settle." Resolving a disagreement is one of the actions of the `settle` tool.